**Pasting the printed workflow into our postmortem: any caveat needed?**

*Our Claude Managed Agents (beta) agent printed its dynamic workflow on request. It looks complete, and I want to attach it to the incident write-up.*

Attach it with a label saying it's the agent's copy. The agent doesn't retrieve a stored file. It writes the workflow out again from its own context, so the text isn't a record. Check it first by lining up its phase names against the `workflow_run.created` event of that same run. That event cuts names to 64 characters, so a longer name in the printout should be compared on its first 64. If the names really differ, treat the workflow as unavailable and base the write-up on the run's events and threads.